# When a hook needs judgment instead of a fixed rule

Carlos, a backend engineer, wants Claude Code to check automatically whether Claude's work answers what he asked for. He tried a shell script full of keyword searches, but the question is a matter of judgment and the script keeps guessing wrong.

Prompt-based hooks suit this kind of decision. A Claude Code hook is normally a shell command run at a lifecycle event. With `type: "prompt"`, no shell command runs. Claude Code passes Carlos's prompt, along with the hook's input data, to a Claude model, and that model has a single task: answering with JSON containing `"ok": true` or `"ok": false`.

```json
{ "type": "prompt", "prompt": "Check if all tasks are complete. If not, respond with {\"ok\": false, \"reason\": \"what remains to be done\"}." }
```

If the decision calls for more capability, Carlos can name a different model in the hook's `model` field.